**Our MES already logs downtime. Won't adding a diagnosis record make the same stoppage show up twice in the report?**

The breakdown-to-next-report skill in Claude for Manufacturing is written to prevent that. It treats the diagnosis record and the downtime row from the MES (manufacturing execution system) as two descriptions of one stoppage and matches them on asset plus start time. A match means the same `asset_id`, with `started_at` falling within the same shift. The production report then carries a single row for the stoppage, with the diagnosis fields attached to it. If no MES row matches, the output says so, and the diagnosis record stands alone as the row.